**`CLAUDE_CODE_RETRY_WATCHDOG_MAX_WAIT_MS`**

`CLAUDE_CODE_RETRY_WATCHDOG_MAX_WAIT_MS` is a Claude Code environment variable that sets a limit on waiting during unattended retry mode. That mode, controlled by `CLAUDE_CODE_RETRY_WATCHDOG`, waits out 429 errors and 529 (overloaded) errors, and this variable caps how long it does so. It was added in Claude Code 2.1.295, which was released on October 8, 2026.